Seconds after an employee starts a Cowork session on the web, a sports league's live monitor sees it in the list, asks for the transcript, receives a 404, and marks the conversation as deleted. A little later the same conversation turns out to be running.

The Compliance API's remote session list gives each session a `status`: `pending`, `active`, `paused`, `archived`, or `failed`. A `pending` session is still being provisioned and has no transcript, so `GET /v1/compliance/apps/sessions/remote/{session_id}/messages` returns 404 for it until provisioning completes. Sessions that have been deleted are never returned, so none of the five values means deletion.

The developer checks `status` first, queues `pending` sessions, and fetches their transcripts on a later pass. Both endpoints are limited to Claude Enterprise organizations and require a Compliance Access Key with the `read:compliance_user_data` scope.